**Cleanup that erases the error you need**

Deleting the leftovers of a failed Argo CD setup sync also deletes the setup log, so a Claude Enterprise MCP tunnel operator should fix the setup error before running this command:

```bash
kubectl delete job,sa,role,rolebinding,netpol -n mcp-tunnel \
  --field-selector metadata.name=mcp-tunnel-setup
```

It removes the setup Job and the other objects the sync left behind. The commands assume the install name `mcp-tunnel`, which you replace if yours differs. While the Job still exists, get the error with `kubectl -n mcp-tunnel logs job/mcp-tunnel-setup`.